**Where to change Claude's access in Slack, and who can do it**

Changing what Claude can reach in Slack, or how it behaves across a company, usually takes an Owner. On the Enterprise plan, someone holding the **Claude Tag Admin** permission can also use most of these controls. For an organization-wide change, that person opens the **Slack** page; for one channel or workspace, they open that scope's own page. Both kinds of page are on the **Channels** tab under **Claude's access**, in the Claude Tag settings at `claude.ai/admin-settings/claude-tag`.